**What is a fallback credit token scoped to on Bedrock and Google Cloud, and is the feature stable there?**

The token, which a refusal provides so that a retry on another model is billed at cache read prices (these differ by model), is bound to your caller identity on Amazon Bedrock, including bedrock-runtime, and on Claude Models on Google Cloud (Google managed). The reason is that those platforms have no workspaces. As for stability, fallback credit is in beta there, under the header `fallback-credit-2026-07-01`. It has the same beta status on the Claude API, Claude Platform on AWS, Claude Models on Google Cloud (Anthropic managed) and Microsoft Foundry. Google Cloud has two variants, and the caller identity note is attached to the Google managed one.